**Enterprise Admin API key versus access token for flagged messages**

*Short version: does the credential type change which flagged messages I can read?*

For messages sent with a user profile, yes. On Claude Platform, the Safety Cases API (beta) lets your tools read the messages flagged in a Safety Case, and the two credentials differ:

- An access token with the `flagged_messages:read` scope can't read a user-profile message, and the request returns 404.
- Some Enterprise Admin API keys can read one, but only in some organizations, so holding such a key isn't a guarantee.

With a key that has this ability, send the profile's ID in the `anthropic-user-profile-id` header when the message has a user profile. Otherwise, use the message's Transcript file, which Anthropic writes to the workspace's Case bucket if it has one.